**Q: I assume `flatten_asm` in the instrument-data-to-allotrope flattening guide throws a KeyError when the technique name doesn't match the keys in my ASM file. Correct?**

No. The `flatten_asm` function, which turns hierarchical ASM JSON into a pandas DataFrame in the bio-research plugin of anthropics/knowledge-work-plugins, looks these keys up with `.get()` and empty defaults. It builds both keys from the `technique` argument:

```python
agg_key = f"{technique}-aggregate-document"
agg_doc = asm_dict.get(agg_key, {})

doc_key = f"{technique}-document"
for doc in agg_doc.get(doc_key, []):
    meas_agg = doc.get("measurement-aggregate-document", {})
```

With `technique="cell-counting"`, the function reads `cell-counting-aggregate-document` and then iterates the `cell-counting-document` list inside it. A missing aggregate key falls back to an empty dict, and a missing list key falls back to an empty list. In either case the loop has nothing to iterate over, so no rows are collected.